**Q: My Claude Agent Skill works great for me. Is there any point in having teammates try it, and what would I even ask them?**

Yes, because your own usage patterns have gaps, and feedback from other people helps you address them. Share the Skill with teammates and observe how they use it. Then ask three questions:

- Does the Skill activate when expected?
- Are the instructions clear?
- What's missing?

These cover activation, clarity and completeness. Incorporate what you hear back into the Skill so that it reflects more than the way you personally work.